The Binder Gauntlet sample README, in Anthropic's life-sciences repository, says that "Four or five entries are plenty for a first run" when it comes to PD-L1 structures from the Protein Data Bank. It notes that other public entries exist, including more antibody complexes, small-molecule-induced dimers and the two-domain ectodomain. Users who want Claude to see more of them can search the PDB by UniProt accession Q9NZQ7.